The Google Vertex AI setup wizard was added to Claude Code in version 2.1.98, released April 9, 2026. It was an interactive flow, opened from the login screen by selecting "3rd-party platform". Once started, the wizard guided the user through four stages: GCP (Google Cloud Platform) authentication, project and region configuration, credential verification, and model pinning.